An infrastructure engineer wants Claude Code in auto mode to stay away from `terraform apply` unless she asks for it herself. She also wants to keep the protections that already exist.

The `autoMode` setting, placed in user or managed settings, adds prose rules to the classifier that reviews actions in auto mode. To extend the built-in rules, every array she sets must include the literal string `"$defaults"`. If she omits it, her rules can replace the built-in ones.

```json
{
  "autoMode": {
    "soft_deny": ["$defaults", "Never run terraform apply"]
  }
}
```

This keeps the built-in `soft_deny` rules and adds one against `terraform apply`, which an explicit user request can override. The same `"$defaults"` entry belongs in `environment`, `allow` or `hard_deny` if she sets those arrays too.